**"Earliest removal" of a Deprecated MCP feature**

Earliest removal is the value that the Model Context Protocol (MCP) specification records for each Deprecated feature, meaning a feature that is still specified but scheduled for removal. It marks only when the feature becomes eligible for removal. It does not fix when the feature actually disappears. The actual removal is a Core Maintainer decision, taken during release preparation, and it may happen later than the earliest removal.